**Quickest way to launch the travel demo in anthropics/commerce-agents? And which ports?**

Use the `run_demo.py` script with `travel` as the vertical. It has three forms for the ACME Travel example:

```bash
python scripts/run_demo.py travel               # API :8001 + storefront :3001
python scripts/run_demo.py travel --merchant     # API :8001 + portal :3101
python scripts/run_demo.py travel --all          # both web apps over one API
```

With no flag, the API comes up on port 8001 and the traveler-facing storefront on port 3001. The `--merchant` flag pairs that API with the supplier's portal on port 3101 instead. Choose `--all` to have the storefront and the portal running together against a single API process.